On Claude Code builds older than v2.1.235, a user with a suspended Claude account was pointed toward signing in again, a step that has no effect on an account hold. Those versions had no separate wording for the hold and described it as an expired login. The text they displayed was `Login expired · Please run /login`, where later versions say `Your account is on hold`.